**Administrator's note: Claude Desktop Code tab problems that land on IT**

Three issues in the Code tab, the Claude Code surface of the Claude Desktop app, involve settings or infrastructure that an organization controls.

**Version ceiling.** An organization can cap Claude Code with `requiredMaximumVersion`. Claude Desktop keeps its own copy of Claude Code for local sessions, and when that copy passes the cap, those sessions fail. Users will quote error details reading "newer than the maximum version allowed by your organization". Either remove the limit or raise it to at least the Claude Code version shown in the message.

**Firewall.** A blank or stuck screen at launch on a managed network is a reason to confirm that the firewall allows the CDN hosts in the network access requirements. For Windows machines, crash logs are in Event Viewer under **Windows Logs → Application**.

**Earlier layout.** The environment is the choice of where Claude runs. Users whose new sessions show it above the prompt box have the earlier layout. There they pick the environment and any project folder or repository above the box, and the permission mode and model in the row beneath it. This layout has no session details panel and no saved local and SSH environments.

With a third-party provider, the Desktop version that moves the environment under the prompt box depends on where sessions run:

| Sessions run on | Desktop version needed |
| - | - |
| The user's computer | v3.1623.0 or later |
| The organization's infrastructure | v4.29.0 or later, supplied by the administrator |

Users who don't know which row applies should ask their administrator, so be ready to answer.